**Returning tool results out of order**

Results for several tool calls do not have to reach Claude in the order they were requested. In the Claude API, a server can answer the calculator request for 30 + 30 with 60 first and the request for 10 + 10 with 20 second, although Claude listed 10 + 10 first. Claude still matches them correctly provided each result carries the right label: po9 on the 60 and ab3 on the 20. Those labels are the unique IDs of the tool use blocks, and each must be repeated in the corresponding result's `tool_use_id`.